With a target journal chosen, Kwame needs to know what it requires, not what journals usually require. The Claude Academy course AI Fluency for Scientists (beta) gives him a prompt for Claude that restricts answers to that one policy:

```
Find the AI policy of [a journal you'd like to submit to] and give me the link. Answer the five questions below from that policy only, not from what you already know.

1. Do I have to disclose that I used AI, and where does the disclosure go?
2. Which uses have to be disclosed, and which don't?
3. Can an AI tool be listed as an author, and who is responsible for the content?
4. What does it say about figures, images or data made with AI?
5. May I use AI when I review manuscripts for them?
```

Kwame then opens the linked policy to check the answers.